**Q: I'm new to this and nervous. If my test script replays fifty saved conversations with enforcement on, can live users be affected?**

No. On the Claude API, the preserved-thinking field works per request: setting it to `drop_block` (discard thinking blocks whose earlier history changed) or `error` (fail the request) opts in only the request that carries it. Your fifty replays get measured and every other production request behaves as before. The danger is where the setting ends up. If it lands in production code, all requests carrying it are enforced, and conversations whose history your harness rewrites start losing reasoning or failing right away. Keep it in the test or eval runner's configuration until the fixes for those history edits have landed.